`agent`, the field that tells Claude Managed Agents (beta) which agent a new session runs, can be written three ways. A plain ID string selects the latest version of that agent. An object with `type: "agent"` pins the session to the version it names. An object with `type: "agent_with_overrides"` changes parts of the configuration for that session alone. The three shapes in Python:

```python
agent=agent.id
agent={"type": "agent", "id": agent.id, "version": 1}
agent={"type": "agent_with_overrides", "id": agent.id, "system": None}
```

A session is an instance of an agent inside an environment, so the create call also needs an environment ID.